Two days before a release, a solo game developer finds that saved progress sometimes fails to load. The cause could sit in any of several files, and he still has a level to finish. He wants help with the hunt while he keeps working.

Anthropic's October 28, 2025 article "Fix software bugs faster with Claude" describes how Claude Code, a command line tool for agentic coding, fits here. Once it is installed with `npm install -g @anthropic-ai/claude-code`, the developer describes the issue he is facing. He then works with Claude to analyze the entire codebase, trace problems across multiple files and implement targeted fixes.

The article's account of the division of labor is that Claude Code handles the investigation while the developer stays focused on building. It also notes that, by default, Claude Code requests permission before modifying files.